**I'd like to switch off `org:billing_attribution` on our app as an experiment, just to see what still depends on it. If something breaks I can put it back, can't I?**

You can't, so don't treat it as an experiment. For an OAuth app that uses Linked billing, the Claude Platform beta that bills your product's Claude usage to customers' own Claude organizations, removing the deprecated scope `org:billing_attribution` on the **Permissions** tab of the Claude Console is final. Once it has been removed, there is no adding it back.

Removal also isn't among the steps for giving customers their own tokens. Those steps are turning on `billing:attribution` and **Offline access**, making sure the app has a default workspace, and having each customer approve again with `billing:attribution offline_access`.